A help desk engineer wants his chat alerts to show a readable label name instead of a long identifier, yet the name never arrives in the events he polls. He is reading the Compliance API Activity Feed (`GET /v1/compliance/activities`), where the `label_name` of a Microsoft Purview sensitivity label is not returned.

`label_name` is the name the file itself gives the label, at most 256 characters, and it comes back only in file metadata and on the files of chat messages. Even there it can differ from the label's display name in Microsoft Purview, and it is null or absent when no name was recorded. For his alerts, he should take `label_id`, the label's lowercase GUID, from the activity and use it to look up the display name in Microsoft Purview.